`option.WithMaxRetries()` is how the Go SDK for the Claude API sets its retry count on the client. Other SDKs spell the same setting differently: TypeScript and PHP use `maxRetries`, Java uses `.maxRetries()`, C# uses `MaxRetries`, and Rust uses `.max_retries()`. The base name of the setting is `max_retries`. When it is left unset, a failed request is retried at most twice, which makes three attempts counting the first one. A value of `0` disables retrying.